Lena's company sells a website builder for restaurants. Customers keep asking for the experience they have seen in AI-powered code editors: describe a change, and the page files get updated. Sending restaurant owners to a separate editor is not an option, and Lena wants to decide exactly how edits reach the files.

Claude's text editor tool, available through the Claude API, lets her team replicate much of an AI-powered code editor's functionality inside their own product. Claude can view files and directories, view line ranges, replace text, create files and insert text at specific lines. Only the tool's schema is built into Claude, and her team writes the implementation that carries out each request. This gives them fine-grained control over how Claude interacts with the file system behind the website builder.